A prototype that sets `inference_geo` for data residency can be correct on Anthropic's own API and still have nowhere to go on Microsoft Foundry, Amazon Bedrock or Vertex AI, since none of the three supports it. Claude features vary by platform in this way, which is why availability gets checked first for those three and for Claude Platform on AWS. If the check shows no support, the developer can either solve the problem another way or send that work through the first-party Claude API.